"Building agents with the Claude Agent SDK," Anthropic's article of September 29, 2025, says the key to verification is giving Claude concrete ways to evaluate its work. It names three approaches that Anthropic found effective: defining rules for an output, supplying visual feedback such as screenshots or renders, and using an LLM (large language model) as a judge of the agent's output.